**I turned inline agents off under `subagents`. Is my lead agent now confined to the agents I picked?**

Only halfway. In Claude Managed Agents (beta), workflows have their own `inline_agents` switch, so disable it under both `subagents` and `workflows`, and list at least one agent in each `predefined_agents` list. An empty list with inline agents off fails with a 400 error.

```json
{
  "multiagent": {
    "type": "multiagent_20261001",
    "subagents": {
      "type": "enabled",
      "inline_agents": { "type": "disabled" },
      "predefined_agents": ["agent_01J8XkN5uT3vHpLqRfWdY2"]
    },
    "workflows": {
      "type": "enabled",
      "inline_agents": { "type": "disabled" },
      "predefined_agents": ["agent_01Lm4cV8yQ2tNs7XbKdR5h"]
    }
  }
}
```

The reason is access control. You limit a predefined (saved, listed) agent by declaring only the MCP servers it needs. An inline agent is unsaved and uses the session agent's servers and tools, so it can't be limited that way. The `multiagent_20261001` type isn't available on Amazon Bedrock.